**What a Claude Code mod can import**

A mod for Claude Code (v2.1.287 or later) can be split over several files, provided each imported file is inside the plugin directory and is named by a relative path such as `./file.js`. Files outside that directory are off limits, and so are bare imports, meaning modules named without a path. The restriction serves the static analysis Claude Code runs on the hooks module. A single exception exists, for types and a few helpers: the bare import `claude-code`.